Byte-identical earlier turns are what keep the prompt cache hitting when a tool is taken away from `claude-opus-5-6` during a conversation. A Python SDK caller achieves this by leaving the tool in `tools` and naming it in a system message appended after a user turn. Below, `tools` is the unchanged list that still declares `get_weather`:

```python
messages = [
    {"role": "user", "content": "Say OK."},
    {
        "role": "system",
        "content": [
            {
                "type": "tool_removal",
                "tool": {"type": "tool_reference", "name": "get_weather"},
            },
        ],
    },
]

response = client.beta.messages.create(
    model="claude-opus-5-6",
    max_tokens=1024,
    betas=["inline-tools-2026-09-15"],
    tools=tools,
    messages=messages,
)
```

The beta header enables mid-conversation tool changes, and the block doing the withdrawal is `tool_removal`.